**I'm new to this. What can the Windsor.ai plugin actually report on once it's in Claude?**

The Windsor.ai Ads and Marketing Data plugin, found in the Claude marketplace, reports on campaigns, keywords, search terms, quality score, impression share and ROAS (return on ad spend). Those six items are named in the plugin's listing as subjects of its reports. The data comes in through Windsor.ai from sources such as Google Ads, Meta Ads (Facebook Ads) and Microsoft Ads, and you can work with it in Claude, Cowork and Claude Code.